**When three attempts are not enough for a Java service**

Two retries, or three attempts in total, is what the Anthropic Java SDK gives a failing Claude API request out of the box. A service that wants a different count changes it at the point where the client is created:

```java
AnthropicClient client = AnthropicOkHttpClient.builder().fromEnv().maxRetries(4).build();
```

That line depends on two imports, `com.anthropic.client.AnthropicClient` and `com.anthropic.client.okhttp.AnthropicOkHttpClient`. The builder method that carries the new number is `maxRetries`.